**Sending the same archive request twice**

A client that is unsure whether its request to archive an MCP tunnel went through can send it again. If the tunnel is already archived, the repeated call makes no change, and the Claude API returns the tunnel. This is how Archive Tunnel, `POST /v1/tunnels/{tunnel_id}/archive`, behaves in the research-preview Tunnels API, which needs `anthropic-beta: mcp-tunnels-2026-06-22` and can change with no deprecation period. Archival itself cannot be undone.